**Q: I had nothing written down, so I answered the regulatory-legal cold-start questions from my head. Can I get something my team can actually read?**

You can, and Claude should offer it. The `/regulatory-legal:cold-start-interview` skill in Anthropic's claude-for-legal repository tells Claude to offer standalone documents built from what it just captured. If you didn't upload materiality criteria, the offer is a materiality rubric showing immediate vs. digest vs. FYI, with your examples, so the team reads the same calibration. If you didn't upload a policy index, the offer is a policy-ownership index, formatted so a new general counsel (GC) or compliance hire "gets the landscape on day one." Both are meant to be shared and maintained.